**Case study: a report-analysis assistant on message threads**

A product lets analysts attach files and then ask Claude a long series of questions about them. The team adopted message threads, a Messages API beta (header `message-threads-2026-08-12`) in which the first request creates a thread and each later request sends only the new messages with the previous response `id`. Four parts of the product had to change.

**File cleanup.** The old code removed a file as soon as the first answer arrived. A thread stores the conversation sent to the model, the create request's `system` and `tools`, and a fingerprint of the fixed fields, but it holds files by reference. The team now keeps each file available while its thread is in use.

**The "end session" button.** The plan was to delete the thread on click. No API deletes a thread, and none lists or reads one either. The button now just stops sending continue requests, and the API deletes the thread no more than 1 hour after its last use.

**The token meter.** The interface shows how large the conversation has grown. Passing `thread` to token counting returns a 400 error, so the meter sends the full conversation with `system` and `tools` and omits `thread`.

**The settings panel.** Analysts can change request settings mid-session. When a change touches a fixed field, so that its value differs from the one stored with the thread, the API returns 400 `thread_fingerprint_mismatch` and names the fields in the message. The client now holds fixed fields steady on every turn, and it starts a new thread when an analyst changes one.